**Troubleshooting a Claude model × effort cost search**

These entries apply to an eval-driven staircase walk across Claude model tiers (rows) and effort levels (columns), judged against a pre-registered quality floor.

**Every cell in the top row fails the floor.** The eval is at or above the models' capability frontier. Stop searching for cost reductions and say plainly that upgrading here is a question of quality.

**You suspect a tier was dropped that might have won.** The cost-plausibility screen, which filters tiers by projected cost before the walk, gives no warning when it wrongly excludes one. The only recovery is the on-fail extension trigger: when the top row's low cell fails and that row's passing cells price near the extension tier above the grid, probe the extension's low cell. Prevention is cheaper, which is why doubtful tiers stay in the grid. A needless inclusion is tested at that tier's cheapest cell, and a fail still eliminates a whole column.

**A smarter tier saved fewer tokens than you assumed.** Expect smarter tiers to spend fewer tokens per task, but do not carry a fixed multiplier between projects. The amount depends on regime and model pair, and existing measurements are single draws that support a direction only.

**Per-token price seems to decide the cost.** Check whether the workload is input-heavy, single-shot and unresponsive to effort. In that exception class per-token price dominates. Keep the usual entry cell, anticipate a quick descent through the tiers, and put your repeats on the bottom rows.